Which speed number matters for a hotel's lobby concierge screen? The developer responsible for it also runs a nightly job in which Claude summarizes guest reviews, and wants to know whether both deserve the same performance target.

For the concierge screen, the metric to watch is time to first token (TTFT): how long a language model takes, after receiving a prompt, to generate the first token (the first small unit of text) of its output. TTFT is an important indicator of responsiveness, and it is especially relevant to interactive applications, chatbots, and real-time systems, where users expect quick initial feedback. A guest standing at the screen with luggage is such a user, and a lower TTFT gives that guest a more seamless experience.

Nobody is waiting on the opening words of the overnight summaries, so the developer sets the TTFT target on the concierge screen.